**Questions a web developer might ask about Claude**

The answers below reflect Anthropic's Claude product overview page.

*Will Claude understand my code files?*
Anthropic describes the coverage as "pretty much any programming language." For front-end work, the named formats include JavaScript (.js), TypeScript (.ts) and React (.jsx, .tsx). Python (.py), Java, C/C++, Go, Rust, Ruby, PHP, SQL and shell scripts are also named.

*What about image assets?*
Claude can understand common image formats. Anthropic's examples are .png, .jpg, .jpeg, .gif, .svg and .webp.

*Does my laptop have to stay open while a task runs?*
Not for a task started from a phone. Claude keeps working in the cloud even when the laptop is closed. From anywhere, the user can check in on progress, redirect Claude or review the result.

*Does every plan include assigning tasks from a phone?*
Four plans have it automatically: Pro, Max, Ultra and Team. It is not automatic on Enterprise plans, which can opt in.

*How much will it cost?*
That depends on the plan. There are Claude plans for personal use, for teams and for enterprises, and they differ in both usage and cost. Anthropic directs people to the Pricing page to pick the plan that suits them.

*Is there a product specifically for coding?*
For coding, Anthropic points readers to Claude Code.